A new colleague joins a team building a greenhouse-monitoring assistant and asks for "the Anthropic settings" so she can match their staging setup. The developer is about to zip the whole configuration directory and drop it into the shared repository.

Only part of it belongs there. A profile is a named configuration that the Claude SDK and the `ant` CLI both read, and it is split across two files under the configuration directory:

```text
<config_dir>/configs/staging.json       non-secret
<config_dir>/credentials/staging.json   secret
```

The file in `configs/` holds settings such as the `authentication` block and `workspace_id`. It is safe to commit or build into an image. The file in `credentials/` holds the cached `access_token` and is secret; the SDK writes it with mode `0600`. The developer commits `configs/staging.json` and keeps the `credentials/` file out of the archive.